**Q: New admin here. Is only plain text chat under Anthropic's BAA, or do voice and web search in Claude Enterprise count too?**

They count. In Claude Enterprise, Chat, Voice, Web Search, and Research are all covered as Eligible Services, meaning services included under Anthropic's Business Associate Agreement (BAA). The version of the agreement matters: these four features are covered under versions of the BAA accepted after 12/2/25, so check when your organization accepted its BAA. Coverage also depends on your Primary Owner having activated HIPAA compliance under "Data and privacy" in the organization settings and accepted the BAA, because a standard Claude Enterprise plan includes no BAA coverage without that action.